A team that wants the SDK to run its tools for Claude in both Messages API requests and Managed Agents sessions has two platforms listed for that combination: the Claude API and Claude Platform on AWS. On either one, the choice of model places no limit, because all models are covered for each of the two APIs. The feature that provides this is the tool runner in Anthropic's SDKs, and it has beta status in both cases.